Slides for a food bank's board meeting are due tonight. Jun, the development associate, has started rebuilding a chart by hand with slide shapes, copying each number from the Claude app, where Claude drew an inline gift pyramid showing the gifts and qualified prospects a campaign needs at each tier.

Redrawing it is unnecessary. When Jun hovers over the pyramid in the conversation, options appear to copy it as an image, ready for a board or campaign committee deck. The image suits a slide. If the board would rather watch the requirements move as the goal is dragged, Jun can instead ask Claude to turn the pyramid into an artifact and bring that to the meeting.